Gustavo scheduled a nightly job that calls `claude -p` to tidy up log summaries. In his interactive sessions, Claude Code asks before sandboxed commands use `~/Logs`, and he approves. The nightly run simply fails to reach the folder, and no question shows up anywhere.

The folder is listed in `sandbox.filesystem.ask` (Claude Code v2.1.354 or later), the list of paths that need approval before sandboxed commands use them:

```json
{
  "sandbox": {
    "filesystem": {
      "ask": ["~/Logs"]
    }
  }
}
```

In some cases a listed path is blocked with no permission prompt, and `claude -p` runs are among them. The same happens for entries that come from the Enterprise Admin Console or from parent settings. An administrator who adds `ask` entries through the Enterprise Admin Console should therefore expect developers to be blocked, with no prompt to approve.